When Dev's data-cleaning agent runs into its usage limit, his script sleeps for a guessed hour and tries again. He would prefer the real reset time and a gauge of how much allowance is spent.

Both numbers are in the Python Agent SDK's `RateLimitInfo`, the state carried by a `RateLimitEvent` when rate limit status changes. `resets_at` is the Unix timestamp at which the rate limit window resets. `utilization` is the fraction of the limit consumed, from 0.0 to 1.0. Each is optional and defaults to `None`, so Dev checks before using them.

```python
def report(info):  # info is a RateLimitInfo
    if info.utilization is not None:
        print(f"{info.utilization:.0%} used")
    if info.resets_at is not None:
        print("Resets at", info.resets_at)
    print(info.raw)
```

The `raw` field holds the full dict from the CLI, including fields that the dataclass doesn't model.